Tool Runner (beta), available in the Claude SDKs, derives a tool's schema automatically from code the developer has already written. The construct it reads depends on the SDK language:

- Python: function signatures
- TypeScript: Zod schemas
- Java: annotated classes
- Go: `jsonschema` struct tags
- Ruby: `BaseTool` subclasses

PHP is different, because its `BetaRunnableTool` wraps a run closure around a schema that is written by hand.